WRTN, a consumer AI aggregator that uses Claude, addresses urban loneliness in Korea through interactive storytelling and AI companionship. In Anthropic's case study on WRTN, CPO and co-founder Djay Lee explained the need: "If you're living in the city, you want to have meaningful connections with your friends, families, and loved ones. But often, you can't be and you're very lonely."